**Controls in place and controls proposed: Cyera and Claude**

Cyera, whose AI security platform maps sensitive enterprise data, gives all its employees Claude access. In a claude.com interview, two of its leaders described ways to give staff room to work with AI while keeping structure around it. Some of these measures were already running at Cyera, while others were advice or ideas.

| Measure | What it does | Status | Described by |
|---|---|---|---|
| Semantic layer in Snowflake | Presents go-to-market and enterprise data as 30 or 40 well-defined, documented tables, connected directly to Claude | Built by Cyera's data engineering team | Steve Klementowski, VP of AI |
| One schema per department | Determines which tables each department gets | In use | Klementowski |
| Role-level security | Stops people from seeing data outside their region | Implemented | Klementowski |
| Sandbox environment | Gives a place to test AI | Advice to companies worried about shadow AI | Joe Tustin, Principal Technologist for Applied AI |
| Agent "graduation" | Moves an agent from one person's use to whole-business use without that person's help | An idea that Tustin said may be needed | Tustin |

The first three measures govern data. They shape what Claude is connected to in Snowflake and which part of it a given employee can reach.

The last two concern experimentation and the agents that people build. On shadow AI, meaning AI use that employees take up on their own, Tustin said: "I don't think shadow AI is a bad metric. It shows you have innovative employees who see the possibilities in front of them." On graduation, he framed it as something an agent earns by passing traditional software engineering gates, with the aim that it lasts.